# Code review: a marketplace entry with settings that Claude Code ignores

A pull request adds this entry to the `plugins` array of a Claude Code `marketplace.json`, the file that lists a marketplace's plugins:

```json
{
  "name": "deploy-tools",
  "source": "./plugins/deploy-tools",
  "descripton": "Deployment helpers",
  "headers": { "X-Team": "platform" },
  "engines": ">=2.1.0",
  "metadata": "internal"
}
```

**`descripton`.** This is a typo. Claude Code loads the file anyway, and `claude plugin validate` warns `Unknown field 'x'. Claude Code ignores it at load time.` The same Warning covers unknown keys at the top level, under `metadata`, and under an entry's `relevance`.

**`headers`.** Both `headers` and `headersHelper` apply only to `archive` sources. On this relative-path entry the field does nothing and earns a Warning, so delete it. If the plugin later moves to an `archive` source, three rules apply. Setting `headersHelper` without `"strict": false` is an Error. Using `headersHelper` with no `source.sha256` pin is a Warning. Request-routing and identity headers aren't allowed in catalog entries, so Claude Code drops them at download time and the validator warns.

**`engines`.** A string is the wrong type. The validator warns that an object is required, and the value is ignored at load time. Inside the object, `claude-code` must be a version range; any other value is an Error and is ignored at load time too.

**`metadata`.** It has to be a free-form object, or it is ignored with a Warning. That also holds for `relevance` (topic and signals) and `experimental` (component declarations).

Suggested replacement:

```json
{
  "name": "deploy-tools",
  "source": "./plugins/deploy-tools",
  "description": "Deployment helpers",
  "engines": { "claude-code": ">=2.1.0" }
}
```